A solo developer hosts a chess-lesson explainer on Azure Kubernetes Service (AKS) and lacks permission to create app registrations in the Microsoft Entra tenant. They ask whether the pods can reach the Claude API without a detour through Microsoft's token service. Workload Identity Federation (WIF) with Kubernetes offers that alternative. The pod skips the Entra exchange and presents its Kubernetes-projected service account token straight to Anthropic. What changes is the federation issuer, the record telling Anthropic whose tokens to trust: this path registers the AKS cluster's OpenID Connect (OIDC) issuer with Anthropic in place of the Entra tenant. The Entra-mediated path, by contrast, registers the tenant's issuer, needs an audience app registration, and has the pod redeem its projected token for an Entra token first.